**The key works in the Git shell but not in the app**

Kwame logs in to his staging server from Git Bash without trouble. Claude Desktop, which his IT team set up to use the same Git for Windows `ssh.exe`, acts as if the key weren't there.

When Claude Desktop on Windows connects an SSH remote session with a non-Microsoft OpenSSH client, including a per-user copy, the client uses the `.ssh` folder of the user's Windows profile. Git Bash can use another folder, so a key or `known_hosts` entry that works there can be missing for Claude Desktop. Kwame checks that both are in his profile's `.ssh` folder.

System-wide settings differ too. The client reads `etc\ssh` under Git's folder, not `%ProgramData%\ssh`, so his IT team places shared SSH settings under Git's folder.